Success, empty output and an exception are all reported the same way for a custom tool (one your C# code executes) in Claude Managed Agents (beta). Normal output goes back as text, empty output is replaced by something like "(no output)", and an exception becomes a failure message for the agent to read, flagged with `IsError = true`. The event that carries any of them is `BetaManagedAgentsUserCustomToolResultEventParams`, tied to the call by `CustomToolUseID`.

```csharp
string text;
bool failed = false;
try { text = RunCustomTool(call.Name, call.Input); } // you write RunCustomTool
catch (Exception ex) { (text, failed) = ($"{call.Name} failed: {ex.Message}", true); }

BetaManagedAgentsEventParams reply = new BetaManagedAgentsUserCustomToolResultEventParams
{
    CustomToolUseID = call.ID,
    Content = [new BetaManagedAgentsTextBlock { Text = string.IsNullOrEmpty(text) ? "(no output)" : text }],
    IsError = failed,
};
await client.Beta.Sessions.Events.Send(session.ID, new() { Events = [reply] });
```